Creating API keys and calling the API in a Claude Platform workspace takes more than playground access. A member limited to the playground is a Workspace User. A member who creates and manages keys and uses the API can be a Workspace Developer or a Workspace Limited Developer, the latter with some Claude Console restrictions. Workspace Admin and Workspace Billing complete the set of five, and one person may be assigned differently from workspace to workspace under these workspace roles.